**I handed my thread a resumption token, and the attempt failed. Do I pass the token again on retry, or is it remembered?**

It depends on whether the thread kept your message. On a message thread (beta) in the Anthropic TypeScript SDK, where resumption uses the `resumption-2026-10-08` beta, the message was kept if `thread.messages` is longer than it was before the call.

If the thread didn't keep your message, pass the token again when you retry. If it did, the token stays in `thread.params`. That second case has a trap: should you reuse those params with other messages, remove the token first. Passing a token also means per-call values, such as credentials, have to be supplied again.